The `checkout` object tells Claude Managed Agents (beta) which state of a `github_repository` resource to start from. `{type: "branch", name: "main"}` selects a branch by name, and `{type: "commit", sha: "..."}` selects one specific commit. A separate field, `mount_path`, overrides the clone directory, which otherwise is `/workspace/<repo-name>`. This TypeScript entry sets both fields:

```ts
{
  type: 'github_repository',
  url: 'https://github.com/owner/repo',
  authorization_token: process.env.GITHUB_TOKEN,
  checkout: { type: 'branch', name: 'main' },
  mount_path: '/workspace/app',
}
```